**What is fallback credit redemption in the Claude API, and which models have it?**

*I saw "fallback credit" mentioned in connection with refusals. New to this. What is it?*

Fallback credit redemption is a beta feature of the Claude API, with the beta header `fallback-credit-2026-07-01`. When a model refuses a request, the refusal can include a credit token in `stop_details.fallback_credit_token`. You then retry the request on another model, called the fallback model, and send the token along so that the retry redeems it.

Ten models support the feature: `claude-fable-5-2`, `claude-mythos-5-2`, `claude-fable-5-1`, `claude-mythos-5-1`, `claude-fable-5`, `claude-opus-5-6`, `claude-opus-5-5`, `claude-opus-5`, `claude-sonnet-5-6` and `claude-sonnet-5-5`. A supported model is only one of the conditions for a token, so some refusals from these models still come back with the field set to `null`.